"Company stage and funding posture" is a pair of questions in Part 1 of the `cold-start-interview` skill, from the product-legal plugin in Anthropic's anthropics/claude-for-legal repository. The first asks for the company's stage: pre-seed, Series A-D, pre-IPO, post-IPO / public, PE-owned or other. The second asks about investor-driven risk overlays that affect how the user calibrates risk, with board reporting, D&O (directors and officers) constraints and public-company disclosure gating given as examples.